**The `/v1/files` endpoints: upload, list, delete**

`/v1/files` is the base path of the Claude Files API, and the HTTP method decides what it does. A `POST` there is UploadFile, which uploads a file. A `GET` on the same path is ListFiles, which lists files. Deletion needs the file's ID in the path and is called DeleteFile. The Files API is out of beta, so no `anthropic-beta` header is needed.

```http
POST   /v1/files             UploadFile
GET    /v1/files             ListFiles
DELETE /v1/files/{file_id}   DeleteFile
```